A product manager files a GitHub issue asking an autonomous agent to build an app. About seven seconds later the issue is marked finished, and no code has been generated. She asks her engineer how a session can end that fast and still claim to be done.

The archived demo anthropics/riv2025-long-horizon-coding-agent-demo traced this in LEARNINGS.md to an unset `PROJECT_ROOT`, the environment variable that tells `claude_code.py` where to find its `prompts/` directory. Unset, the script searched the cloned target repo. When that repo had no `prompts/` committed, `SessionManager.get_project_prompts_dir()` raised `FileNotFoundError` and `main()` returned immediately with exit code 0. The outer monitoring loop in `bedrock_entrypoint.py` detected the exited subprocess and called `release_github_issue()`, which applied the `agent-complete` label. The whole chain took about 7 seconds. The fix applied was to set `PROJECT_ROOT=/app` in the subprocess environment.